**A half-converted transport wrapper and what it returns**

When the `anthropic` Python SDK 1.x ends up receiving `httpx.Response` objects from the old library, look inside the project's custom transport. A wrapper passes requests on to an inner transport, and the responses come from whichever library built that inner object.

```python
class TracingTransport(httpx2.BaseTransport):     # converted
    def __init__(self):
        self._inner = httpx.HTTPTransport()       # still old httpx
```

Since 1.x works on `httpx2`, the maintained fork of `httpx`, the wrapper needs both an `httpx2.BaseTransport` parent and an inner `httpx2.HTTPTransport()`.